**Filtering `classic.SessionStart` on `source`**

`classic.SessionStart` is a Claude Code event that fires after `/clear`, `/resume`, and `/branch`, each of which resets a mod's `$.state`. It also fires at startup and after compaction, and compaction leaves `$.state` as it was. A mod that reloads state filters the hook on `source` so that it runs for the three resets only. `/branch` reports its source as `fork`. Here `count` is a value defined with `atom`:

```javascript
async function loadCount($) {
  const saved = Number((await $.store.get('count')) ?? 0)
  await update($, count, () => saved)
}

on('classic.SessionStart', { source: ['clear', 'resume', 'fork'] }, async ($, e, next) => {
  await loadCount($)
  return next(e)
})
```